**Is there a slash command in Anthropic's finance repo for getting an overview of a whole industry? I've only seen `/comps` mentioned.**

Yes. In Anthropic's GitHub repository anthropics/financial-services, the equity-research vertical plugin has a sector slash command, defined in `plugins/vertical-plugins/equity-research/commands/sector.md`. Vertical plugins are the repository's bundles of skills, slash commands and data connectors, grouped by financial-services vertical. The command file opens with this front matter:

```
---
description: Create a sector overview report
argument-hint: "[sector or industry]"
---
```

The description, "Create a sector overview report", states what the command is for. The argument hint, "[sector or industry]", shows that the expected input is the name of the sector or industry the report should cover.